**Risk register entry: loss of the downgrade path**

*System:* self-hosted Claude Managed Agents server, on a release that includes dynamic workflows (beta). With this feature, an agent writes a script that starts many agents, and the server executes the script as a workflow run.

**Risk.** Once a workflow run has taken place, releases that predate dynamic workflows can't start on the database. A failed run has the same effect as a successful one.

**Likelihood.** No operator action is needed to trigger it. The feature is on by default. Any agent whose multiagent type is `multiagent_20261001` has workflows unless its definition turns them off, and such an agent can start a run without being asked.

**Impact.** Going back to an older release then means restoring a backup taken before that first run. Every change made after the backup is lost.

**Mitigation.** Turn dynamic workflows off before any run happens. The switch belongs in the settings file, not in `.env`, and the change has to be applied:

```yaml
workflows:
  enabled: false
```

**Limit of the mitigation.** The setting is preventive. It does not stop a run that is already open, which continues until it finishes or someone ends it. If such a run exists, the first run has already happened and the backup is the only way back.

**When to revisit the configuration.** Apart from rollback planning, an operator should adjust dynamic workflows in three cases:

- The amount that one task spends on model requests has to be limited.
- Background work has to be stopped.
- Code written by an agent is not allowed to run outside a sandbox.